Two minutes, against an afternoon of manual review, is the time Anthropic's case study gives for a contract redline in an internal test at Box. The request was to mark up a real contract so that its governing jurisdiction changed from New York to California. Box's Darryl Sladden said of the result, "It was smart enough to change not only the state, but the city and all the additional clauses that talked about court." The entire document was output by the Box Agent.